**Q: Can Claude operate a regular program on my machine, with the mouse and everything? Do I have to request that each time?**

That feature is computer use, currently in beta in the Claude desktop app. It lets Claude work in other apps and programs through your screen, mouse, and keyboard.

You turn it on in Settings. From then on, you don't need to request it for every task. Claude uses computer use on its own when a task needs it, and it also uses it when you ask for it directly. Expect to see activity on your screen: while computer use is working, Claude is the one moving the cursor and typing.